Eight skills for working with GoHighLevel come bundled with a single connector in one Claude marketplace plugin. For reading there are `summarize-conversation` and `export-messages`; for sending, `reply-in-conversation`, `schedule-message` and `use-message-templates`; for team notes and inbox upkeep, `comment-for-team` and `tidy-inbox`; and for everything outside conversations, `more-gohighlevel-tools`. The connection to `mcp.makebox.ai` is made by the connector Makebox Ghl. Together these parts form MakeBox's Conversations & SMS for GoHighLevel plugin.